**Why a gateway may serve more MCP servers after upgrading**

A Claude apps gateway can end up serving more managed MCP servers once it is upgraded to Claude Code 2.1.321. The reason is that the servers from every policy that matches are now added together, counting policies written with `match: {}`. The changelog attaches this warning to gateways that were already configured with `policy_mode: layered`.